After an MCP server changes its tools, a Claude Managed Agents (beta) setup that wraps the server as custom tools needs two actions. First, the tool declarations are made again, either on the agent itself or, for a session that is idle, by updating the agent configuration. Second, the self-hosted sandbox worker that forwards calls to the server is restarted, because it lists the server's tools only at startup.